`*.claudemcpcontent.com` is the firewall entry for MCP App widget iframes in Claude Desktop on third-party (3P). It has to be a wildcard because each MCP Apps widget loads in a sandboxed iframe on its own generated subdomain of `claudemcpcontent.com`. The widget iframes also load fonts from `assets.claude.ai`, so that host needs a rule too. Both are non-essential service hosts, which the perimeter firewall must allow while `disableNonessentialServices` is `false`.